A clinic student recomputing a deadline needs the governing rule, because a typical range only shows what is plausible and carries no weight as a holding. For that reason the Notes column of each row is supposed to cite the rule, next to a typical range measured from the triggering event. Rows are meant to exist for the deadline types a clinic regularly handles, one row per type. This is the layout of `IL.md`, the Illinois plausibility-bands file in the Claude for Law School Clinics plugin from Anthropic's claude-for-legal repository.